**Carrying instructions across self-hosted sessions**

Instructions that should persist from one Claude Code self-hosted session to the next belong in a `CLAUDE.md`, either in the runner image or in the repository. Dropping memory files under the host's `~/.claude/projects/` accomplishes nothing: the runner omits `projects/` from the snapshot that seeds sessions, and the files don't enable anything. The feature whose default storage lives under that directory is auto memory, which starts off in these sessions unless they are Claude Tag sessions. Self-hosted environments are available in public beta to Team and Enterprise plans.